**Is `inference.provider: gateway` mandatory as soon as any gateway sits between my server and the model?**

It isn't. If the gateway takes the same requests as the Claude API and uses one long-lived credential, a self-hosted Claude Managed Agents server stays on the default `anthropic` provider. Put the gateway's address in `ANTHROPIC_BASE_URL`, and put the credential that the gateway expects in `ANTHROPIC_API_KEY` or `ANTHROPIC_AUTH_TOKEN`.

Take care if you choose `ANTHROPIC_AUTH_TOKEN`. Delete `ANTHROPIC_API_KEY` in the same change, or the server sends that key to the gateway in place of your token. On Docker Compose, the key is in `.env`. On Kubernetes, it's in the `cma-server-upstream` Secret, which has a different name if your server values file sets `earlierNames: true`.